**The Activity Feed as a record of Claude Tag changes**

The Claude Tag events in the Activity Feed reveal which settings a change touched. Their role in debugging is to answer "what changed?", whereas reading what applies in a channel shows each setting and where it comes from. Use them when troubleshooting work done with the Claude Tag API, which is in beta and open only to Claude Enterprise organizations.